A retired bus driver named Ollie wants to bake his late aunt's spice cake, but her card has faded to pale brown, half the words are shortened, and the amounts read "a little" and "a good handful." His two attempts at guessing came out differently.

Claude can work from a photo or file of the card itself. Once Ollie uploads it in the Claude app, Claude can read the handwriting, interpret the abbreviations and understand how the recipe is structured, even though the card is faded or damaged. To solve the guesswork over amounts, he spells out what he wants in his message: "Decode the handwriting, convert vague measurements into precise amounts, and write clear steps."